Choosing a number you will keep for a long time matters when signing up for Claude. Someone who verifies with a number and later wants to swap in another will find no way to do so. The restriction begins at phone verification: after that step, the number associated with the Claude account cannot be changed.